**Q: Most of my day is spent in Chrome and Microsoft 365. Does the Claude Cowork course say anything about those, or is it strictly about Cowork itself?**

It covers both. The Claude Academy course "Introduction to Claude Cowork" has a part named "Use Claude wherever you work", which contains two lessons: "Claude in Chrome" and "Claude for Microsoft 365". This is the third of the course's four lesson groups. It comes after "Make Claude Cowork yours", which deals with global instructions, projects, skills and plugins, and before "Sharing and safety in Claude Cowork".